The founder of a small analytics SaaS copies names and addresses from prospects' emails into a spreadsheet every evening and wants a TypeScript script to take over. Structured outputs on Claude Platform suit data extraction: the script describes four fields, and Claude answers with JSON in that shape.

```typescript
import { z } from "zod";
import { zodOutputFormat } from "@anthropic-ai/sdk/helpers/zod";

const ContactInfoSchema = z.object({
  name: z.string(),
  email: z.string(),
  plan_interest: z.string(),
  demo_requested: z.boolean()
});

const client = new Anthropic();

const response = await client.messages.parse({
  model: "claude-opus-5-6",
  max_tokens: 1024,
  messages: [{
    role: "user",
    content: "Extract the key information from this email: John Smith (john@example.com) is interested in our Enterprise plan and wants to schedule a demo for next Tuesday at 2pm."
  }],
  output_config: { format: zodOutputFormat(ContactInfoSchema) }
});
```

For that email, the Claude TypeScript SDK with `claude-opus-5-6` places an object such as `{ name: 'John Smith', email: 'john@example.com', plan_interest: 'Enterprise', demo_requested: true }` in `response.parsed_output`. Each property maps to one spreadsheet column.